**One travel assistant, several clouds**

A small company sells a travel-booking assistant to businesses that each run on a different cloud. The assistant needs Claude to call the company's own flight-search function. The lead developer worries that this ability exists on only one provider, or is still experimental on the others.

The capability he needs is defining tools, which means describing a function so that Claude can call it. Its status is stable on each of these platforms:

- Claude API
- Amazon Bedrock, and also Amazon Bedrock (bedrock-runtime)
- Claude Platform on AWS
- Claude Models on Google Cloud, both Anthropic managed and Google managed
- Microsoft Foundry

A customer on Microsoft Foundry and another on Google-managed Claude Models on Google Cloud can therefore both be offered an assistant that relies on a flight-search tool definition.